Developers building event-driven Zoom integrations get two worked examples from the Zoom plugin in Anthropic's knowledge-work-plugins repository, both linked from its `build-zoom-rest-api-app` skill. Anyone who needs an Express.js server that performs CRC validation is pointed to the example called Webhook Server. For automatic download of recordings via webhook events, the matching example is Recording Pipeline.